To pass a project tag filter on a Claude Platform report, usage has to satisfy every key listed and any one value listed for each key. The Usage and Cost Analytics API accepts 20 tag values per request across all keys together and answers a larger filter with a `400` error. Usage lacking a value for a tag is selectable too, by an empty string in the SDK or `ant` CLI, or by `tags[claude_project][cost_code][]=` in a URL. These are the rules of the `tags` filter, in beta under `analytics-usage-cost-2026-08-24`; its keys and values sit in the URL and may be logged.